The head of a discovery group is scheduling a design review and asks what exactly the team will have on the table: how many candidates, how large, and with what evidence attached to each.

A run of Binder Gauntlet, the Claude Code skill in Anthropic's `anthropics/life-sciences` marketplace, produces a panel of about 30 de novo miniprotein designs of 50 to 120 residues. Six things accompany every design. There is the sequence and a model of the designed complex. There is the site it targets, along with the reason that site was chosen. Interface-confidence scores come from at least two structure-prediction programs, together with a check that those programs agree on the pose. Finally, each design carries a structural-cluster label. The guide cautions that a confident prediction does not prove that a design binds, so reviewers still have to judge the panel.